Malpractice defense, continuity at handoff, supervision visibility and file retention are the four grounds offered for recording a law school clinic's contacts with its clients. The list opens the purpose statement of a skill that keeps a dated, per-case communications log. That skill is `/client-comms-log`, which belongs to the Claude for Law School Clinics plugin (legal-clinic) in Anthropic's anthropics/claude-for-legal repository on GitHub.